**After running reg-gap-analysis, I should end up with a saved file I can keep working from, right? Not just a chat answer?**

That's right. The reg-gap-analysis skill, part of the ai-governance-legal plugin in Anthropic's claude-for-legal repository, tells Claude to save its output as a dated markdown document. The remediation plan table in that document then becomes a tracker, and its status is updated as items close. The table for work due before enforcement has this shape:

```markdown
| Gap | Fix | Owner | Due | Status |
|---|---|---|---|---|
| [gap] | [specific fix] | [name] | [date] | [ ] |
```

Should-do items, which are important but do not block enforcement, use the same table.